**Q: Our deployment tool wrote `"wslInheritsWindowsSettings": "true"` with quotes, and a colleague's test box has `"yes"`. Does Claude Code accept either of those?**

The first is fine and the second is a problem. `wslInheritsWindowsSettings` makes Claude Code on WSL read managed settings from the Windows policy chain. On Claude Code v2.1.282 or later, it accepts `true` and `false` with or without quotes, and it reads `null` as removing the key.

Any other value, such as `"yes"`, is not simply ignored. When an admin-controlled Windows source sets one, that source counts as a present admin document with the chain turned on. Claude Code then skips both `/etc/claude-code` and HKCU, and a warning at startup names the key. Change the value to `true`, `false` or `null`.